**Q: Our brand materials are patchy, honestly. If we run Tribe AI's Brand Voice plugin anyway, where will the output tell us what's missing?**

Look under "Data Gaps & Recommendations." In the guideline template that the Brand Voice plugin for Claude Cowork uses for generated brand voice guidelines, that heading covers what is missing and the specific actions that would fill the gaps. It is written as a markdown checklist, and every line pairs one gap with a recommendation for filling it:

```markdown
- [ ] [Gap 1]: [recommendation to fill it]
- [ ] [Gap 2]: [recommendation to fill it]
```

Each item begins with an unchecked box.